**Asked by a platform engineer:** Before I build dashboards, how deep is the trace hierarchy for a Claude API call made through the Anthropic Java SDK from one of my own operations?

**Answer:** Three levels. In OpenTelemetry, a span is one timed unit of work, and spans nest. Your application span sits on top and contains the SDK span, and the SDK span contains the API span.

That shape depends on timing. The SDK call has to run while your span is the current one, which is how the Claude API spans join your own trace:

```java
Span span = tracer.spanBuilder("summarize_issues").startSpan();
try (Scope scope = span.makeCurrent()) {
    // Anthropic SDK call goes here
} finally {
    span.end();
}
```

Here `summarize_issues` is the outermost of the three levels.